`deniedDomains` is a list in Claude Code's sandbox settings, and the sandbox lists apply to sandboxed shell commands. Claude's WebFetch tool is outside their scope. In a session behind a self-hosted Agent Proxy, a host that appears only in `deniedDomains` stays reachable through WebFetch as long as the proxy allows that host. Stopping WebFetch from reaching it requires a block at the proxy, or turning WebFetch off.